The OAuth-through-tunnel setup for MCP tunnels on Claude Platform (research preview) lets Anthropic's back end call your authorization server via the tunnel, and it has three steps. First, give the tunnel's proxy a route for the authorization server and restart the proxy:

```yaml
routes:
  mcp: http://your-mcp-server:8080
  auth: http://your-auth-server:8080
```

Second, have the authorization server serve split-endpoint discovery metadata, in which only `authorization_endpoint` uses your allowlisted hostname. Third, point the MCP server at the tunnel issuer, `https://auth.<tunnel-domain>`.